The ip-legal takedown skill in Anthropic's claude-for-legal repository ends its fair-use gate by asking the user for a conclusion: fair use is unlikely, debatable or likely. The answer is recorded in the notice file. On "debatable" or "likely," Claude is told not to draft the DMCA notice and to route the matter to attorney review. The message it gives includes the reason: "Sending a takedown on a use that is protected by fair use is the exact §512(f) exposure the statute creates."